A travel startup answers travelers' chat questions live and also rewrites thousands of hotel descriptions overnight. Its developer wonders whether both jobs must be served the same way. Anthropic offers three service tiers on the Claude API, meant to balance availability, performance and predictable costs; service tiers are a legacy feature.

Standard is the default and suits both piloting and scaling everyday use cases, so the live chat belongs there. Batch is best for asynchronous workflows that can wait or that benefit from being outside your normal capacity, which describes the overnight rewrites. Priority Tier is available only to organizations with an existing capacity commitment, and new commitments are no longer sold. A startup without a commitment therefore chooses between Standard for the chat and Batch for the descriptions.